**My manager assumes upgrading from Claude Fable 5 to Claude Fable 5.2 will raise our per-token rates. Is she right, and what do we actually gain?**

The base rates go down. Claude Fable 5.2 charges $8 per million input tokens and $40 per million output tokens, against $10 and $50 for Claude Fable 5, a 20% reduction on each side. Its knowledge is also fresher: the reliable knowledge cutoff, the date through which a model's knowledge is most extensive and reliable, is June 2026 for Claude Fable 5.2 and January 2026 for Claude Fable 5.

Several headline specs don't move. Each model offers a 1M-token context window and 128K max output, each runs always-on adaptive thinking (the model decides how much to think), and each defaults to `high` effort on the Claude API.